# Groups in Claude Enterprise role-based permissions

On a Claude Enterprise plan, role-based access control (RBAC) connects members to capabilities through groups. An administrator defines custom roles, assigns groups to those roles, and adds members to the groups.

**Where groups come from.** Groups can be created by hand in Organization settings > Groups. An organization that uses SCIM directory sync has a second option: it can sync groups from its identity provider instead of building them manually. That option depends on the provisioning mode. Under Invite only or JIT provisioning, SCIM-synced groups aren't supported, and RBAC works only with manually created groups.

**Where groups live.** When several organizations share a parent organization, groups are managed at the parent level and propagate down to every child organization. A group viewed from your organization may therefore list people who belong to other organizations. Their presence in the list doesn't give them access to yours, because a custom role assigned to a group grants capabilities only to members who are part of your specific organization.

**What happens when the parent changes.** An organization can request a move from one parent to another, although this is rare in practice. After such a move, its groups and roles become undefined, and they have to be created again.

**Why membership matters before migration.** Migration means changing a member's role to "Custom." Before doing that, confirm that each person you plan to migrate belongs to at least one group that is assigned to a custom role. Anyone migrated without that group or role coverage loses access to all governed features, meaning the features that custom roles control.